A support lead at a travel agency asks Tomás one thing: has the refunds channel in Slack been set up for Claude yet? Tomás has the channel's Slack identifier and does not want to page through every channel in the workspace.

The Claude Tag beta API's List Slack Channels endpoint, which lists the set-up channels of one Slack workspace, also handles this lookup:

```
GET /v1/organizations/claude_tag/slack_channels
```

He passes `slack_channel_id` as well, which looks one channel up by its Slack identifiers. If the refunds channel is set up, `data` holds that channel. If it is not set up, `data` is empty, and that answers the lead's question. His script normally sends `limit` and `page`, but both are ignored in this kind of lookup.